**Letting Claude bring up related work next to the current task**

A backend developer has one Claude Desktop Code session for an API and another, which he started last week, for the client library. He used to find the second one himself and arrange the two side by side whenever a change touched both.

Split view handles this. Claude Desktop v18.19841.1 (2026-12-01) changed it so that Claude in a local session can open the user's other Code sessions beside it, not only the sessions Claude started. In Manual, Accept edits and Plan modes, Claude asks first.

Opening a session does more than display it. It can start the session and continue its work, as when the user opens it personally. Before approving the request, the developer should be ready for last week's client-library work to pick up again.